**`scan-all-external` in scan-plugins**

`scan-all-external` is an input of the `scan-plugins` GitHub Action in anthropics/claude-plugins-community, and its default is `false`. The README describes it as a nightly full-sweep mode. With the default, the action reviews only the external marketplace entries that changed against `base-ref`. When the input is true, every external entry becomes a target of the scan.

```yaml
        with:
          scan-all-external: true
```